Dana runs a small events agency and keeps a long note that she pastes into every Claude conversation: how her team vets venues, which steps come in what order, and which tools hold the bookings. She wants that material to live somewhere reusable.

A Claude plugin fits this need. A plugin is a group of files that can teach Claude how to do a specific job by encoding a team's methodology, workflows and tool connections. It can include three types of components. Skills hold the knowledge and workflows that shape how Claude works, connectors link Claude to tools, and sub-agents are specialized helpers for complex tasks. Dana doesn't have to pick the parts herself: she describes the venue-vetting job, and Claude builds the right combination from her description. Plugins are available on all paid plans (Pro, Max, Ultra, Team, Enterprise).